**What a .docx file is**

A .docx file, the format of Word documents, is essentially a ZIP archive. Inside it are XML files and other resources, and these can be read or edited. The docx skill in Anthropic's claude-agent-sdk-demos repository, part of the resume-generator demo, opens its overview with this description before laying out the different tools and workflows Claude has for creating, editing or analyzing such a file.